Midway through a bulk update of a pet supply shop, one product's new description comes back from the store cut short. The owner, Felix, wants to know what happens next and how he will learn which items actually changed.

The catalog refresh in Anthropic's `seo-ai-visibility` skill, in the Small Business plugin, has a rule called "Stop on the first surprise." If a write errors, or a field comes back different from what was sent, Claude is told to stop the run and report instead of continuing through the remaining batches. Felix's shortened description meets the second condition, so the later batches would not go ahead.

Reporting also happens batch by batch. For each one, Claude lists what was applied, what was skipped and what failed, with product names, so Felix can see exactly which listings are affected.